**First results, late results, and trust**

First results and late results, the latter being results that an async tool delivers later in the conversation, get the same treatment on the Claude API: both are untrusted. So is the output of every other tool while a call is running. Placement is part of the practice. Tool output stays inside `tool_result` blocks and shouldn't be moved into `system` prompts or plain user `text` blocks. Doing this lowers the risk of prompt injection but doesn't remove it.